A research assistant compares the transcript files that a colleague's script saved from a Zoom interview. The captions begin at zero and each lasts equally long, while the text file shows dates and clock times. She wonders whether something broke.

If the script follows the multi-format transcript example in the Zoom plugin's RTMS skill (anthropics/knowledge-work-plugins), that is the expected output. The example stores the first transcript segment's timestamp as `startTimestamp`, and VTT and SRT cue times are measured from it. Every cue ends a fixed 2 seconds after it starts. Plain-text lines instead carry the segment's absolute time in ISO form.

```javascript
if (startTimestamp === null) {
  startTimestamp = timestamp;
}

const relative = timestamp - startTimestamp;
const endTime = relative + 2000; // 2 second duration

const txtLine = `[${new Date(timestamp).toISOString()}] ${userName}: ${text}\n`;
```

For the clock time of a remark she reads `transcript.txt`. The VTT and SRT files give its offset from the first segment.